**Decision guide: choosing the Claude Managed Agents event that answers a product question**

Feature requests for a Claude Managed Agents integration usually reduce to picking the right event. Types are written in dot notation, so the namespace before the dot narrows the search.

| The request | Events to read |
| --- | --- |
| "Show what this session has used so far." | The latest `session.usage` |
| "Flag processing errors." | `session.error` |
| "Indicate when the model is generating." | `span.model_request_start`, `span.model_request_end` |
| "Show that grading is under way." | `span.outcome_evaluation_start`, `span.outcome_evaluation_ongoing`, `span.outcome_evaluation_end` |
| "Display the state of a workflow run." | `workflow_run.created`, `workflow_run.status_running`, `workflow_run.status_idle` |
| "Tick off the run's steps." | `workflow_run.phase_started`, `workflow_run.phase_ended` |
| "List the threads this run made." | `session.thread_created`, matched on `workflow_run_id` |
| "Show which agent thread wrote to which." | `agent.thread_message_sent`, `agent.thread_message_received` |

Some rows come with conditions. A `session.usage` event is a snapshot of cumulative usage and tracked list cost, which is why only the newest one matters. The model request spans mark inference starting and completing, whereas the outcome evaluation spans track the grader and belong to outcome-oriented sessions.

For a run's threads, compare `workflow_run_id` with the run's id, because the field is `null` on any thread that a run did not create. Cross-thread messages belong to multiagent sessions, and the field to read depends on direction: a sent event names the destination in `to_session_thread_id`, and a received event names the origin in `from_session_thread_id`.